A vice president reviewing a junior banker's buyout workbook adds up where the money comes from and where it goes, and the totals differ by a few thousand dollars. He wonders whether a small gap is acceptable.

Under the lbo-model skill in Anthropic's financial-services repository (model-builder plugin), it is not. The skill's verification checklist for an LBO (Leveraged Buyout) model requires any sections that must balance, such as Sources/Uses or Assets/Liabilities, to balance exactly. The plug, meaning the one item that serves as the balancing figure, has to be calculated correctly.

If the model includes a balance sheet, the checklist adds more tests. Assets must equal Liabilities + Equity. Each period's beginning balances must equal the prior period's ending balances. A check row must be included, and it must show zero.